**`claude plugin marketplace update` after a maintainer's rename**

`claude plugin marketplace update <name>` is the command that lets you keep a Claude Code plugin marketplace whose name was refused for impersonating an official Anthropic marketplace, provided a settings file doesn't declare it inline with `"source": "settings"`. Wait until the maintainer renames the marketplace, then run it:

```bash
claude plugin marketplace update <name>
```

Publishers make the rename in their `marketplace.json`, and users then update the marketplace instead of removing it.